The ui-toolkit skill of the partner-built Zoom plugin, in Anthropic's knowledge-work-plugins repository, lists five common problems with the Zoom Video SDK UI Toolkit: the React 18 peer dependency error, an invalid JWT token, CSS not loading, components not showing, and session join failures. For all of them it directs the reader to the file `troubleshooting/common-issues.md`.